A genetic epidemiologist has a set of variants linked to type 2 diabetes, but no account of which genes they point to or what biology those genes share. Looking up each one by hand takes her days.

Claude with ToolUniverse, a desktop extension for the Claude Desktop App, can carry out a variant-to-gene-to-pathway workflow. It searches the GWAS Catalog of genome-wide association studies for disease-associated variants and maps SNPs to genes with Ensembl and NCBI databases. It then retrieves functional annotations from Gene Ontology, analyzes tissue-specific expression with GTEx data, and identifies pathways with KEGG and Reactome. A prompt for her case:

```
From GWAS hits for type 2 diabetes, map variants to candidate genes, summarize functional annotations and tissue expression, and return enriched pathways with supporting references and links to primary sources.
```